Client registration is the step in Model Context Protocol (MCP) authorization, specification version 2026-07-28 for HTTP-based transports, where an MCP client gets its client ID. The client MUST complete it before initiating the authorization flow. Three mechanisms qualify: Client ID Metadata Documents, pre-registration, and Dynamic Client Registration. The last of these is deprecated, and it remains in the specification only for backwards compatibility with authorization servers that lack support for Client ID Metadata Documents.